**Q: Where does the Westlaw research skill for Claude live, and what tools can it use?**

It is the `cocounsel-legal:deep-research` skill, part of the CoCounsel Legal external plugin in the anthropics/claude-for-legal GitHub repository. The file is `external_plugins/cocounsel-legal/skills/deep-research/SKILL.md`, and its heading is "Westlaw Deep Research." Its front matter gives the name, a version of 0.1.0, and two allowed tools, `mcp` and `Bash`:

```yaml
name: cocounsel-legal:deep-research
version: 0.1.0
allowed-tools:
  - mcp
  - Bash
```

The research itself is run through calls to the `cocounsel-legal` MCP server, which the skill requires to be connected.